`span.outcome_evaluation_ongoing` is a heartbeat in Claude Managed Agents (beta), sent while an outcome evaluation is in progress. An outcome is something defined for the agent to work toward, through the `user.define_outcome` event. The heartbeat has two companions: `span.outcome_evaluation_start` signals that evaluation has started, and `span.outcome_evaluation_end` signals that an evaluation cycle has completed. All three are span events, the observability markers that wrap activity for timing and usage tracking.